To cancel the current task, or to verify that the vault is protected while Claude or another AI agent controls the browser, a user can open the 1Password browser extension at any moment. The protection needs no activation, since the extension has it enabled by default, and it does not depend on the 1Password for Claude beta being connected. Its name is Agentic Mode.